**The report builder in the claude-api skill skipped one of my eval runs without any warning. The folder has results and traces. It's called `v2-shorter-tools`.**

The folder name is the cause. Variant directories must be named exactly `baseline` or `v<N>`, such as `v1` or `v2`. The report builder silently ignores anything that doesn't match, so a suffix disqualifies the folder, just as it does for `v1-better-prompt`. A different scheme like `variant_a` is ignored too.

Rename the directory to `v2`. To keep the descriptive name, write it as the first line of `change.md` inside that directory. `change.md` records what changed and why, and its first non-heading line becomes the variant's one-line description in the report.